A release engineer at a furniture retailer ships a faulty update to the store staff's product-lookup plugin. She tries to switch members back to the previous version, gets a `400`, then tries to upload a fix and gets another `400`.

Her Claude Enterprise organization uses a customer-managed encryption key, one that the retailer controls. While it is unavailable, the Plugins API rejects these writes with `400` and either `cmek_key_disabled` or `cmek_key_network_blocked`:

```
POST /v1/organizations/plugins                       # create a plugin
POST /v1/organizations/plugins/{plugin_id}/versions  # create a version
```

Changes to the served version, the one that members receive, fail in the same way. They go through `POST /v1/organizations/plugins/{plugin_id}`, and both rollback and promotion are blocked. Seeing either code, she needs the key restored first and can then repeat the rollback. Installation settings, which control who can use an organization-owned plugin, work normally in the meantime.